**When centrally delivered settings run a token script**

Omar, an IT lead, pushes Claude Code configuration to his engineers from a server. It includes a private plugin catalog and a script that fetches access tokens. A colleague asks whether people will be asked before that script executes on their machines.

The script is a `headersHelper` command on the marketplace's `url` source, and Claude Code (v2.1.238 or later) sends its JSON output as HTTP headers. For a command declared in server-managed settings, the answer depends on the session. In an interactive session where Claude Code asks for approval, the command runs only after the user approves the delivered settings. In one where Claude Code skips the dialog, it runs without asking.

Omar can tell engineers who see the approval dialog that the token script waits for their approval. A managed settings file on the machine differs: its command runs without asking.